# Incident review: a docs assistant whose input tokens jumped

**What happened.** A support bot built on the Claude Messages API let users paste links, and the web fetch tool retrieved the full content of those pages. One week its input token count rose sharply, and the team suspected that each fetch carried a fee.

**What the responses showed.** The team read the `usage` object of the logged responses. The number of fetches a request made is reported as `web_fetch_requests`, nested in `server_tool_use`:

```json
"server_tool_use": {
  "web_fetch_requests": 1
}
```

The count per request had not changed, and it would not have explained the bill, because web fetch on the Claude API has no additional charge. A developer pays standard token prices for fetched content that enters the conversation context.

**Cause.** Users had started linking long reference pages. An average 10 kB webpage takes about 2,500 tokens, while a 100 kB documentation page takes about 25,000, ten times as many for one fetch. A 500 kB research paper PDF takes about 125,000.

**Fix.** In the Messages API, web fetch is enabled by an entry in the request's `tools` array, and its settings (`max_uses`, domain lists, `citations`, `max_content_tokens`) sit on that same entry. The bot's entry had no content limit, so the team added one:

```json
{
  "type": "web_fetch_20250910",
  "name": "web_fetch",
  "max_uses": 5,
  "max_content_tokens": 10000
}
```

`max_content_tokens` protects against fetching large content inadvertently. The value 10000 was this team's choice; the right figure depends on the use case and the budget.